**Q: I pushed the policy that blocks user mods in Claude Code. How do I prove that it took effect on a given laptop?**

Try to load a mod on that machine and see whether it's refused. Start Claude Code with `--plugin-dir` and the path of a directory that holds a mod (a plugin that runs code inside Claude Code):

```bash
claude --plugin-dir ./first-mod
```

When `allowManagedModsOnly` is in force through managed settings, the mod's hooks don't run. Both the transcript and the debug log then contain a message from the built-in guard, the policy mod that enforces the option. That message names the refused mod and `allowManagedModsOnly`. If it's missing, check that the policy is in force on that machine.